**Design note: model families and versions in Claude Tag**

Claude Tag (Claude in Slack, for Team and Enterprise plans) accepts two kinds of model name. A version, such as Claude Opus 5.5, is one specific model. A family, such as Opus or Sonnet, stands for the newest model of that line on offer. Families appear in four places.

**Thread switches.** A request such as "use the latest Opus here" makes Claude switch to the newest Opus model that the organization offers.

**Channel defaults.** The default model decides what new threads in a channel start on. When it was requested as a family, it tracks that family over time. If the organization later gets a newer model in the family, new threads start on it with no change to the setting.

**The direct message selector.** When model selection is enabled for the organization, the **Home** tab of the Claude app in Slack has a selector for one-to-one direct messages. It shows only organization-allowed models and places family options like **Opus (latest)** ahead of specific versions. Under a family option, each new conversation opens on that family's newest model.

**Fast mode.** This faster, higher-cost mode, which an Owner must first allow for the organization, runs on Opus models. Turning it on with `@Claude !fast` keeps an Opus thread on its current model. A thread on another model, Sonnet for instance, moves to the newest Opus model that the user can use, and Claude's reply names it. Newest does not guarantee faster: replies speed up only when that Opus version supports fast mode.